For a quick raw HTTP test of Claude on an Amazon Bedrock (`bedrock-runtime`) global endpoint, the AWS access key and secret go in `-u`, the session token goes in the `x-amz-security-token` header, and `--aws-sigv4` takes `"aws:amz:us-west-2:bedrock"`. The body sets `anthropic_version` to `bedrock-2023-05-31`.

```bash
curl https://bedrock-runtime.us-west-2.amazonaws.com/model/global.anthropic.claude-opus-5-6/invoke \
  --aws-sigv4 "aws:amz:us-west-2:bedrock" \
  -u "$AWS_ACCESS_KEY_ID:$AWS_SECRET_ACCESS_KEY" \
  -H "x-amz-security-token: $AWS_SESSION_TOKEN" \
  -H "content-type: application/json" \
  -d '{
    "anthropic_version": "bedrock-2023-05-31",
    "max_tokens": 1024,
    "messages": [{"role": "user", "content": "Write a haiku about rain."}]
  }'
```

In this cURL command the model ID, `global.anthropic.claude-opus-5-6`, appears in the URL path.